A business that wants Claude to delegate its go-to-market work, meaning marketing, sales and related growth tasks, can send that work to a dedicated AI growth agent. The agent's Claude marketplace listing compares it to a growth hire or a marketing team for the business. Both the agent and the connector that lets Claude hand jobs to it carry the name Revnu.